**Q: Can I feed last year's saved request bodies straight into a Claude Fable 5.2 break measurement?**

Convert them first. The measurement counts `thinking` blocks that fail the Claude API's preserved-thinking check after a history edit, but Claude Fable 5.2 rejects these older shapes before any check runs:

- `thinking.type` set to `enabled` or `disabled`
- `tool_choice` forced to `any` or `tool`
- an assistant prefill (a pre-written assistant turn) as the last message
- non-default `temperature`, `top_p` or `top_k`

List which of these your captures contain before measuring. The replay script `drop_block_probe.py` leaves a prefill alone, and the resulting 400 shows up in its "not evaluated" line.